**Changing video frames before Zoom sends them**

Adding a custom overlay, applying an effect or running face detection on a video feed means getting hold of each frame before it is transmitted. In the Zoom Video SDK for Web, that interception and modification is the job of the `VideoProcessor` class. The Zoom plugin in anthropics/knowledge-work-plugins covers it in its Video SDK Web reference under the heading "Video Processor (Custom Effects)".